**Telling Claude what the partial summaries are**

To turn a list of partial summaries into one coherent summary, a prompt has to contain them all and explain where they came from. The Claude Cookbook's "Summarization with Claude" guide (published August 7, 2024) joins the list with the Python expression `"".join(chunk_summaries)` and states that the pieces summarize multiple related documents from different truthful sources. The resulting text, stored as `final_summary_prompt`, is the user message of the last meta-summarization call:

```python
response = client.messages.create(
    model="claude-sonnet-5-5",
    max_tokens=max_tokens,
    system="You are a legal expert that summarizes notes on one document.",
    messages=[{"role": "user", "content": final_summary_prompt}],
    stop_sequences=["</summary>"],
)
```